To see whether Anthropic has any open restriction or ban on a Claude API user profile, look at the list of open actions on the `UserProfile` object; an empty list means none is open. That list is the `enforcement_actions` array. A caller that uses `user-profiles-2026-09-04` or an earlier beta header receives neither this array nor `enforcement_status`, because both are left out of the object under those headers.